Suppose an agent runs on the newest Claude Opus model, such as Claude Opus 5.5, and misses its quality target in your evals. You raise the effort setting and the results still fall short. That is a signal to move up to the frontier model. Demanding reasoning and long-horizon agentic work point to the same choice on the Claude Platform: Claude Fable 5.2.